**Review checklist: four rules to verify in an S&P Global earnings preview**

A reviewer comparing a finished HTML report with the earnings-preview-single skill (S&P Global plugin, GitHub repository anthropics/financial-services) can test these four rules by inspection.

**Does the disclaimer appear exactly three times?** The required text is "Analysis is AI-generated — please confirm all outputs". Look for it in a centered yellow banner just before the cover header, inside the page-footer div, and on the first line of the appendix, above the table. The header and appendix use `class="ai-disclaimer"`; the footer version is different:

```html
<div class="footer-disclaimer">Analysis is AI-generated — please confirm all outputs</div>
```

The skill regards a report without the disclaimer as incomplete.

**Are management quotes inside the narrative?** Quotes from the most recent earnings call should appear as indented blockquotes that serve as evidence for thesis points. A heading that collects them separately breaks the rule.

**Do colors in the estimates table follow the sign?** In the y/y (year-over-year) Change column, a negative number takes `class="neg"` and shows red, a positive number takes `class="pos"` and shows green, and zero or N/A takes `class="neutral"`. Judgment about whether a change is minor plays no part: -1.1% is red every time.

**How many bars does Figure 3 show?** The revenue growth y/y chart should have 4 rather than 8. Eight quarters are fetched, but a quarter belongs in this chart only when its year-ago quarter is also available, and that is typically true of the most recent 4.